**Pre-launch checklist: cost controls for a hand-written Claude fallback retry**

Work through these items before shipping code that catches a refusal (a request declined by a Claude model) and resends the request to a second model, the fallback model.

1. **Confirm the model.** Refusals and fallback pricing covers `claude-opus-5-6`, `claude-opus-5-5`, `claude-opus-5`, `claude-sonnet-5-6`, `claude-sonnet-5-5`, `claude-haiku-5-5`, `claude-fable-5-2`, `claude-fable-5-1`, `claude-fable-5`, `claude-mythos-5-2`, `claude-mythos-5-1`, and `claude-mythos-5`.

2. **Expect a fresh cache write.** A prompt cache is tied to a single model. What the first model cached is not shared, so the retry writes the conversation into the fallback model's own cache.

3. **Claim fallback credit.** Fallback credit changes the price of the portion that was already cached: that portion is billed at the cache read price instead. The read price differs by model.

4. **Pass along the token.** Because you are writing the retry yourself, the credit is redeemed only by sending the token that came with the refusal. Make sure that the error-handling path keeps the token long enough to include it in the retry. If you use server-side fallback or client-side fallback instead of your own retry, the credit is applied for you.

5. **Remember which model answered.** Store it with the conversation and direct later turns to it. Going back to the first model spends an attempt that is likely to be declined again. The trade-off is that those later turns no longer get the first model.